5,700+ hotels and residences in 110+ countries is the scale of the Accor selection that one Claude marketplace listing says its users can reach. By the listing's account, the properties begin at smart economy and extend up to exceptional luxury, and a user can discover rooms among them, compare them and book one. These figures come from the listing for ALL Accor, a plugin for searching and booking Accor hotels with Claude.